Does streaming a Claude Managed Agents session on Claude Platform on AWS take a different permission than fetching its events without a stream? It does not. A live viewer that opens `GET /v1/sessions/{id}/events/stream`, or follows a single thread with `GET /v1/sessions/{id}/threads/{id}/stream`, is authorized by the same AWS IAM action as a script that calls `GET /v1/sessions/{id}/events`. Reading a session's resources, threads and thread events relies on that action too. In every one of these cases the policy must allow `GetSession`.